An error from the Claude API in one case and a thrown exception in the other: those are the two outcomes for a Messages request that carries no conversation messages in the Anthropic Java SDK. The non-streaming `create()` method is the one that receives the API's error, and `createStreaming()` is the one that throws over the absent field. Such a request can be built by setting the token limit and model as usual and then forcing the omission with `JsonMissing.of()`, imported from `com.anthropic.core.JsonMissing`:

```java
MessageCreateParams noMessages = MessageCreateParams.builder()
    .maxTokens(1024L)
    .model(Model.CLAUDE_OPUS_5_6)
    .messages(JsonMissing.of())
    .build();
```